A museum's curators ask Claude about loans and storage locations through a Claude Enterprise MCP tunnel. The install was first set up with the gift shop tunnel's ID, and now that it is corrected, the developer plans to remove its signing authority from every page that lists it.

That plan would take the assistant down. Once a certificate authority (CA) is revoked, requests fail immediately on any install that still uses it. The failures continue until an Owner adds the CA again or the CA is replaced. The cleanup after a wrong domain or ID therefore revokes a CA only on the wrong tunnel, here the gift shop's, and never on the correct one. Even there, the CA stays if a gift shop install still uses it. For a research preview tunnel, these steps apply only on release 3.0.0 or later.